**Waiting on a reply from Claude in Slack**

A reply that hasn't arrived can look like a lost message, but with Claude Tag in Slack the likelier explanation is often a task still in progress. Two signs point that way. One is a reaction from Claude on the message you sent. The other is the working indicator beneath the thread, shown in direct messages as a line reading "is thinking…". Either sign usually means work is continuing.